Over six months, a platform engineer named Owen has poured every deployment rule, example and troubleshooting note into one 2,000-line instruction file for Claude Code. He dreads editing it, and he wonders what all that text costs him when he only asks a small question.

The file is the SKILL.md of an Agent Skill, and its size matters because skills share Claude's context window, the space Claude works from, with the conversation. When Claude activates the skill, it loads the contents of SKILL.md into context. Cramming everything into one file of that length therefore causes two problems: it takes up a lot of context window space, and it is hard to maintain.

Owen's fix is to keep the essential instructions in SKILL.md and move the detailed material into separate files that Claude reads only when needed.